**From key pair to login: HTTP authentication in order**

A domain owner who prefers hosting a file to editing DNS can authenticate to the official MCP Registry, now in preview, by following a fixed order. Start inside the project directory of the MCP server and derive an `mcp-registry-auth` file from a public/private key pair. Upload it so the domain serves it at `/.well-known/mcp-registry-auth`. Only after the file is hosted does the login happen, using the `mcp-publisher` CLI's `mcp-publisher login http` command.